The "Share" button in the upper right corner of a chat within a Claude project (Team or Enterprise plans) starts the process of sharing that chat, which is not shared by default. Clicking "Share" again in the pop-up creates a shareable link. The link points to a snapshot containing all messages sent before sharing, including any artifacts. Messages sent after sharing remain private by default.